Order matters when a Python client watches a Claude Managed Agents (beta) workflow run, meaning one execution of a multi-agent program written by the agent: listening comes before sending. The message goes out through `client.beta.sessions.events.send`, and the loop then branches on `event.type`. Both steps sit inside the context manager returned by `client.beta.sessions.events.stream(session_id)`.

```python
with client.beta.sessions.events.stream(session_id) as stream:
    client.beta.sessions.events.send(
        session_id,
        events=[{
            "type": "user.message",
            "content": [{"type": "text", "text": "Review the files in /contracts."}],
        }],
    )
    for event in stream:
        match event.type:
            case "workflow_run.status_ended":
                print(event.result.type)
            case "session.status_terminated":
                break
```